The head brewer likes long, rambling tasting notes. Her developer, who runs a label-copy generator on the Claude API, found that capping notes at three sentences raised the eval score, and it went in with four other edits. She wants some of those edits but perhaps not that one.

In the final report of `/claude-api hillclimb`, the workflow that iterates on an app against a fixed eval, the length cap carries the tag `[TUNE]`. That tag marks an applied change that is a judgment call: it improved the score, but the app's owner could reasonably decline it. Its counterpart, `[REQUIRED]`, marks a change that fixes something broken.

Every applied change gets one of the two tags, so the diff can be accepted selectively. The brewer can keep the fixes, keep the `[TUNE]` items she agrees with, and turn down the cap.